A reviewer working on Claude Models on Google Cloud (Anthropic managed) or Claude Platform on AWS needs another route for any flagged message that was sent with a user profile: the Transcript file in the workspace's Case bucket, provided the workspace has such a bucket. Direct reads of those messages are unavailable on both platforms. The remaining reads are confined to messages that a Safety Case of the organization lists. Both rules belong to Anthropic's beta Safety Cases API.